A hobbyist developer has downloaded Anthropic's single agent loop kit as a zip file. He has no API key yet and wants to confirm that everything runs on his laptop without spending money.

The kit has a free check for this in its support-desk example. After unzipping, he runs:

```bash
cd single-agent-loop-kit/examples/support-desk
KIT_MODEL=fake python3 evals/run_eval.py --variant smoke
```

No API key is needed and nothing is spent, because the 19 tasks run on an offline stand-in model. He should see nineteen lines ending in `19 tasks ran on the offline stand-in model, 0 harness errors. The plumbing works.`

The check confirms only that the pieces connect. The stand-in follows keyword rules, so this run is not scored. Scores come from the real run described in `examples/support-desk/RUNBOOK.md`.